**Q: The gift list Claude made is sorted by person. Great for planning, annoying in the store. Fix?**

Ask Claude to reorganize it by store type. Claude's gift list comes organized by recipient, but once the ideas are generated you can have it regrouped before you head out. Something like "Reorganize this list by store type rather than by person" does the job.

The benefit shows up during the shopping run. Everything you need from one store, Target for instance, appears in one place, so you aren't bouncing between your wife's section, your son's section and your dad's section of the list while you shop.